**CLAUDE.md and TypeScript strict mode**

CLAUDE.md, the Claude Code file for always-on project instructions, is the place to tell Claude to use TypeScript strict mode in a project. The file loads into every conversation, so the strict mode instruction is in context whatever the user asks for. A skill, by contrast, loads on demand and joins the conversation only when Claude matches a request to it.